**Q: Got a 403 disabling a federation rule for a workspace. Where in the response do I look for a specific reason?**

Read `error.details.error_code` in the response body. The Claude API's Remove Federation Rule Workspace endpoint (beta), `DELETE /v1/organizations/federation_rules/{federation_rule_id}/workspaces/{workspace_id}`, can return the error code `sandbox_egress_restricted` with HTTP status 403, and that code appears as the value of `error.details.error_code`.

Like any method, this endpoint can also return the general HTTP errors, so don't conclude from the status alone which error you received. Have your error handling inspect `error.details.error_code` and compare it with `sandbox_egress_restricted` before treating the failure as that case.